**Is the MCP client a separate box that sits next to the GitHub MCP server, or does it go somewhere else in my architecture?**

In a typical Model Context Protocol (MCP) architecture, the MCP client lives inside your application's own server. From there it communicates with an MCP server, which is the component providing the tools, such as an MCP server for GitHub. Traffic between the two goes both ways: the client sends requests out, and the MCP server sends results back. Your server contains the client whether the GitHub MCP server runs locally and talks over standard input/output or is connected over a network protocol such as WebSockets.